Version 2.115.0 or later is what `cdk --version` should report when a failed `cdk deploy` of the Claude Code Agent demo is being diagnosed. Three other checks go with it. Running `cdk bootstrap` checks the bootstrap, `aws sts get-caller-identity` verifies the AWS credentials, and `rm -rf cdk.out` followed by `cdk synth` clears the CDK cache. This guidance appears under the troubleshooting heading "CDK Deploy Fails" in the infrastructure README of the archived repository anthropics/riv2025-long-horizon-coding-agent-demo.